"Try a different account" is the option on the Claude for Outlook browser sign-in page that lets a person with a Free Claude account sign in through an organization instead. The Free plan does not include the add-in, but someone who also belongs to an organization on a Team or Enterprise plan does not need to upgrade. They select "Try a different account", choose that organization, and select "Connect" again.